**We're moving our Claude Managed Agents app to an API key from a new team workspace. Anything to change in the Console links that we log?**

Yes, if they contain `default`. The trace URL has this form:

```
https://platform.claude.com/workspaces/{workspace}/agents/sessions/{session_id}
```

Here `{workspace}` must be the workspace that owns the API key. `default` works only when that is the organization's Default workspace, so your team workspace needs its workspace ID in that position.

Your code cannot derive the ID from the session, because the session response includes no workspace field. Copy it from the URL bar while you are in the Console, or keep it as a config value alongside the API key. A leftover `default` link lands on a "Session not found" page.